Calling a Zoom Windows Meeting SDK method at the wrong moment, or without enough permissions, produces a specific error, as the troubleshooting notes in the partner-built Zoom plugin explain. A developer can narrow it down with three questions: are the method's documented prerequisites met, is the meeting in the correct state, and does the app have host or co-host status if the method needs it? The return value that signals this problem is `SDKERR_WRONG_USAGE`.